"Make me a portfolio" was all a copywriter planned to type into Claude, until she realized it said nothing about her taste or her worry over getting the page online.

A prompt asking Claude for a portfolio site should do three things. It should tell Claude to build from the uploaded resume and project files, specify design preferences, and state that deployment guidance is needed. For design, she can ask for something "sophisticated and editorial" and tell Claude to avoid generic layouts, AI-looking gradients, or too much symmetry. For deployment, which means publishing the site live, she can write:

```
After you create it, walk me through publishing it live on the internet. Assume I've never deployed a website—I need exact steps that don't require any coding knowledge.
```